**Q: A colleague told me the Gusto plugin can actually run payroll from inside Claude, but that not everyone gets that feature. Did she have it right?**

She did, on both counts. The Gusto plugin's listing in the Claude marketplace says: "Eligible customers can also run payroll in Claude." The plugin therefore goes beyond querying and analyzing payroll and people data, and its tool list includes one named `run_payroll`. The condition matters, though. Running payroll in Claude is limited to eligible customers, so connecting a Gusto account to Claude doesn't in itself mean that the ability is available to you.